An editor who manages a large library of web pages asks what would be left for her to do if software could spot weak pages and rewrite them.

Alex Halliday, CEO of the AI search content platform AirOps, described one division of labor in Anthropic's AirOps case study. "We're building toward a world where an agent identifies an underperforming page, drafts updated content grounded in brand voice, and publishes it, with a human only needing to confirm strategy and provide edits when needed," he said. In that picture the agent handles three steps: finding the page, drafting the update, and publishing it. The person keeps two jobs, confirming the strategy and editing where needed. Halliday spoke of this as a goal that AirOps was working toward, and he added, "Claude is central to that vision."